**I assumed every new feature that shipped with Claude Opus 4.7 was gated by a beta header. Which headers do I collect for task budgets, `xhigh`, and bigger images?**

Only one of those three needed a header. In the April 16, 2026 release of Claude Opus 4.7:

- Task budgets, an advisory token budget for a full agentic loop, launched in beta and required `task-budgets-2026-03-13` on your requests.
- The `xhigh` effort level, which sits between `high` and `max`, required no beta header.
- High-resolution image input, up to 2,576 pixels on the long edge, was automatic and required no beta header either.

A Claude API request to Opus 4.7 that used `xhigh` effort and a large screenshot but no task budget therefore needed no beta header for those features.